A developer making a language-tutoring app learns that Claude reads her lesson-planning instructions only when a lesson plan is needed. She concludes that length no longer matters and pastes in pages of teaching theory.

Her instructions live in `SKILL.md`, the main file of an Agent Skill, and she is right about the loading: at startup only the Skill's name and description are pre-loaded, and Claude reads `SKILL.md` once the Skill becomes relevant. The cost is delayed, but it still arrives. After Claude loads the file, every token in it competes with the conversation history and other context.

In a tutoring session, that history holds the student's earlier answers and mistakes, and the theory pages would compete with it. She should keep `SKILL.md` concise, limiting it to context Claude does not already have, such as her app's own lesson format.